Consider a homework helper built on the Claude API that displays replies as unformatted text. A student asks for an equation, and the answer comes back with markup around it instead of ordinary characters. Nothing in the request needs to trigger this, because Claude's latest models start from that notation whenever they write mathematical expressions, equations or technical explanations. The notation is LaTeX, and the developer who would rather have plain text must say so in the prompt.